No error comes back when you give a Claude workspace a rate limit higher than its organization has, and no extra capacity comes with it either. The Rate Limits API saves the larger value but applies the lower of the workspace value and the organization value for that limiter type. A successful Set Workspace Rate Limits response therefore doesn't prove the number you sent is the one enforced. Compare each returned limit's `value` with the organization's figure, which the response reports in the `org_limit` field. This endpoint requires Admin API credentials and is unavailable on Claude Platform on AWS.